Ingrid runs the build pipeline for a team that writes its own Claude Code plugins. Her job currently searches command output for words that look like errors, and it breaks whenever the wording differs from what she expected.

Exit codes are a steadier signal. Every `claude plugin` subcommand, run from a shell or script, exits `0` on success and `1` on failure. Two subcommands go further. `claude plugin validate` adds exit code `2`, which means an unexpected error, and `claude plugin eval` adds more exit codes of its own.

```bash
claude plugin install formatter@my-marketplace
echo $?
```

For this install step, `0` lets the pipeline continue and `1` should stop it. In a step that runs `validate`, Ingrid can treat `2` separately from `1`, so an unexpected error gets flagged differently from an ordinary failure.